**Plugin sign-ins and secrets from Code after a reset**

Resetting Claude Desktop on third-party (3P) on a device doesn't clear the plugin server sign-ins a user made in **Code**, nor the secret plugin settings typed there. Both need separate removal. The place to find them is shared with Claude Code in the terminal: they're kept in Claude Code's own credential store.